**I just registered the Entra application for Claude Desktop gateway sign-on. Nobody can use it until I add them, correct?**

The default is the opposite. Once you register the application for Claude Desktop's LLM gateway single sign-on, anyone in your Microsoft Entra tenant can sign in to it. The registration option **Accounts in this organizational directory only** limits sign-in to your own directory, but it doesn't narrow things down to particular people inside it.

To choose who can sign in, restrict the app to a set of users in Entra. Microsoft describes how in its guide to restricting an app to a set of users, at `https://learn.microsoft.com/entra/identity-platform/howto-restrict-your-app-to-a-set-of-users`.